**Q: Our traces from Claude Code had gaps after a Code Mode run that fired off a huge number of calls. I was planning to use traces as our audit record, so now I'm a bit worried. What should we do?**

Audit from events instead. Code Mode is Claude Code's experimental feature in which Claude's JavaScript makes the tool calls. After that code makes many calls, OpenTelemetry spans can be lost in two situations: Claude Code exits right away, or your collector falls behind. Export OpenTelemetry events alongside your traces and treat the events as the audit record.

Events can be lost too. To avoid that, run a collector that responds quickly and accepts large requests. Settle this setup before your users turn on Code Mode.